**Why can't I change the Claude Tag version for this Slack workspace? And if I do change it, am I stuck with my choice?**

First check whether Claude Tag is on there. The **Claude Tag version** setting lives on the **Advanced** tab of the workspace's or channel's page, and it is unavailable while Claude Tag is off for that workspace or channel. The enable switch is at the top of the **General** tab.

You aren't locked in: moving a workspace or channel between **New** (Claude Tag) and **Inherit** (the parent's value) can be reversed. If the setting is missing altogether and you're on the Team plan, a single switch on the **Slack** page normally replaces these per-workspace and per-channel controls.